**I'm defining a table for Cowork admin events from the Compliance API. Which columns are shared, and which one can I count on always being there?**

Count on `actor`. In the Claude Compliance API feed (`GET /v1/compliance/activities`), it is non-optional on `org_cowork_enabled`, `org_cowork_disabled`, `org_cowork_mcp_always_allow_enabled`, `org_cowork_mcp_always_allow_disabled`, `org_cowork_otlp_settings_updated`, `org_cowork_remote_enabled` and `org_cowork_remote_disabled`. Its shape varies: it can be an `APIActor`, a `UserActor`, an `UnauthenticatedUserActor` or one of nine more kinds.

The other shared fields are optional: `type`, `id`, `created_at`, `organization_id` and `organization_uuid`. The last two may also be null. `type` defaults to the activity's own name, such as `org_cowork_remote_enabled`. Let those five columns accept missing values.